**Signs of a generic AI-generated frontend**

A purple gradient on a white background is a prime example of a clichéd color scheme in AI-generated design. Three other signs go with it: font families that are overused, layouts and component patterns that are predictable, and cookie-cutter design with no character specific to its context. A developer using Claude Opus 4.5 or Claude Opus 4.6 through the Claude API can name all four in the system prompt as things to avoid. Anthropic's sample `<frontend_aesthetics>` snippet already contains them as a list.